"Who is actually in the finance group?" a controller at a retail chain asks the developer who maintains the company's Claude Enterprise tooling. The developer can answer with one request to the Claude platform's organization API. The List RBAC Group Members endpoint lists the members of an RBAC Group:

```
GET /v1/organizations/rbac_groups/{rbac_group_id}/members
```

The finance group's ID replaces `{rbac_group_id}`, and the path ends in `/members`. The method is what makes this a listing: `GET` on this path reads the membership, whereas `POST` on the same path adds a User to the group. Dropping `/members` from the `GET` request would retrieve the RBAC Group itself by ID, which is a separate endpoint.